A `messages` array, a `max_tokens` value and a `model` field, laid out as they are for the Claude API, make a valid request shape for Claude in Amazon Bedrock too. Streamed responses need no special format either, because the service uses standard SSE, short for server-sent events. The address is specific to Amazon Bedrock, and its hostname includes the AWS region being called. The endpoint is named `bedrock-mantle`, and its URLs follow the pattern `https://bedrock-mantle.{region}.api.aws/anthropic/v1/messages`, where `{region}` takes a value like `us-east-1`.